**`cache_creation_5m_tokens` and `cache_creation_1h_tokens`**

`cache_creation_5m_tokens` and `cache_creation_1h_tokens` are attributes of the OpenTelemetry event `claude_code.api_request`, available on Claude Code v2.1.300 or later. The first is the number of tokens the API response reports as written to the prompt cache with a five-minute lifetime, and the second is the number written with a one-hour lifetime. When the API response doesn't report them, both are `0`, even if `cache_creation_tokens` (the tokens used for cache creation) is above zero.